Seeing `schema_compilation_rate_limit_exceeded` after a call to Claude Opus 5.6 or Claude Sonnet 5.6 means that your organization's share of time for compiling JSON output schemas is used up. It is a different cause from the per-minute request and token limits, although the Claude API reports both with status 429. On Amazon Bedrock and Vertex AI the condition is a 529. Either retry later, or cut down the number of different schemas you send.